Zero errors is the stopping point for Step 4 of the Claude Code Migration Kit, and it is reached in rounds. Each round needs a new queue of build errors for the patch-writing fixers, which comes from a single rerun of the survey build. Just one process may perform that rerun: the daemon that owns the build. Anthropic's survey build prompt, `prompts/05-survey-build.md`, reserves the job for it.